Lists in a customer relationship management (CRM) system can be handled from Claude with the five tools `list_lists`, `get_list`, `create_list`, `add_to_list`, and `remove_from_list`. Saved views get a smaller set of two, namely `list_views` and `execute_view`. These seven tools are part of item, the Claude marketplace listing on claude.com for searching, analyzing, and acting on CRM data.